# Troubleshooting: `TypeError` when constructing an `Anthropic` client after upgrading the Python SDK to 1.x

**Symptom.** Code that built its own HTTP client for the `anthropic` Python SDK on 0.x fails on 1.x with a `TypeError` as soon as the client is created:

```python
import httpx
from anthropic import Anthropic

client = Anthropic(http_client=httpx.Client())  # TypeError on 1.x
```

**Cause.** SDK 1.x runs on `httpx2`, the maintained fork of `httpx`. A client from the old package is rejected when given as `http_client=`, and the error comes at construction, before any request is sent.

**Fix when the module uses `httpx` only for the SDK.** Alias the import and leave every other line as it is:

```python
import httpx2 as httpx
from anthropic import Anthropic

client = Anthropic(http_client=httpx.Client())
```

**Fix when the module also calls other services through `httpx`.** Import the two packages side by side and move only the objects destined for the SDK:

```python
import httpx
import httpx2
from anthropic import Anthropic

client = Anthropic(http_client=httpx2.Client())
other_service = httpx.Client()
```

**Check the neighbours.** Whole clients (`Client` and `AsyncClient`) are one item on a longer list. Every `Timeout`, `Limits`, `HTTPTransport`, `AsyncHTTPTransport` and `MockTransport` that is handed to the SDK also has to be the `httpx2` version, so search the module for each of those names while fixing the client. `MockTransport` makes test files part of that search.